An old desktop scheduling program at a community theater had no API, so a developer let Claude operate it on screen. Moving a rehearsal meant pressing the mouse button on a block and releasing it elsewhere. Long cast lists ran past the window's edge, and the program froze briefly after each save.

The updated computer use tool, `computer_20250124`, was released on February 24, 2025 with new command options that fit these chores:

- Mouse commands: `left_mouse_down`, `left_mouse_up` and `triple_click`
- Other commands: `scroll`, `hold_key` and `wait`

The developer could rely on `left_mouse_down` and `left_mouse_up` for the separate press and release, `scroll` for the cast lists, and `wait` for the pause after saving.

One condition came with the tool: `computer_20250124` required the beta header `computer-use-2025-01-24`. The bash and text editor versions released the same day needed no such header.